A language school resets its tutors' Slack setup each term. The Java reset tool sends an empty add-on list plus a note field for its own records, and the request fails with `400`.

Update Bundle Plugins in the Claude Tag API (beta, Claude Enterprise organizations only) accepts just one body field, `plugin_ids` (`pluginIds` in Java). Any other field returns `400`, so the note has to go. The field sets the plugins of a Bundle, the instructions and access attached to Slack channels:

* A list of IDs replaces the list, ignoring repeats.
* An empty list or `null` clears it.
* Omitting the field changes nothing.

To clear the list, send:

```json
{"plugin_ids": []}
```

In Java that is `List.of()`, in Go `[]string{}`, and in the CLI `--plugin-id '[]'`. Cleared plugins can't always be added back.